A team lead, Oskar, wants his project's `.mcp.json` to launch a script stored in the project. He copied `${CLAUDE_PROJECT_DIR}` from a plugin's configuration into `args` and assumed it would behave identically.

The two places follow different rules. Claude Code sets `CLAUDE_PROJECT_DIR` in the environment of a spawned stdio server, a Model Context Protocol (MCP) server running as a local process, and not in its own environment. Referencing it through `${VAR}` expansion in `command` or `args` therefore requires a default. This holds for project-scoped `.mcp.json` entries and for local- or user-scoped entries in `~/.claude.json`.

```json
{
  "mcpServers": {
    "example": {
      "command": "python",
      "args": ["${CLAUDE_PROJECT_DIR:-.}/server.py"]
    }
  }
}
```

Plugin-provided MCP configurations are the exception. They substitute `${CLAUDE_PROJECT_DIR}` directly and need no default, which explains the form Oskar copied.